**Measuring a compacted conversation with the token counting endpoint**

Threshold compaction is a beta feature of the Claude Messages API. When input tokens reach a trigger value, the API summarizes older context and returns the summary in a `compaction` block. After one or more compactions, the size of your local message list no longer tells you how many tokens a request will carry.

The token counting endpoint, `/v1/messages/count_tokens`, answers that question. It applies any `compaction` blocks already in the prompt, so its result is the effective count after earlier compactions. It never starts a new compaction. In the Python SDK, pass the `compact-2026-01-12` beta and the `compact_20260112` edit:

```python
client = anthropic.Anthropic()
messages = [{"role": "user", "content": "Help me build a website"}]
count_response = client.beta.messages.count_tokens(
    betas=["compact-2026-01-12"],
    model="claude-opus-5-6",
    messages=messages,
    context_management={"edits": [{"type": "compact_20260112"}]},
)

print(f"Current tokens: {count_response.input_tokens}")
print(f"Original tokens: {count_response.context_management.original_input_tokens}")
```

Two numbers come back. `input_tokens` holds the current count, and `context_management.original_input_tokens` holds the original count.

The endpoint can apply only the blocks that are present in `messages`. In an application that continues from the summary alone, they get there through the ordinary append after each reply:

```python
messages.append({"role": "assistant", "content": response.content})
```

Because this line stores the whole `response.content`, any `compaction` block is included automatically. The application also keeps sending the `compact_20260112` edit on its later message requests. Code that saves only the reply text would leave the block out of the list.